**How do I initialize the Zoom Cobrowse SDK on my customer page, and how do I know it worked?**

Call `ZoomCobrowseSDK.init` with a settings object and a callback. This is the form given in the Cobrowse SDK get-started guide of the partner-built Zoom plugin for Claude, in the anthropics/knowledge-work-plugins repository. The callback receives one object with `success`, `session` and `error`:

```javascript
const settings = {
  allowCustomerAnnotation: true,
  piiMask: { maskType: 'all_input' },
};

ZoomCobrowseSDK.init(settings, function ({ success, session, error }) {
  if (success) {
    console.log("SDK initialized successfully");
    // session object is now available
  } else {
    console.error("SDK init failed:", error);
  }
});
```

Check `success` first. When it is true, the `session` object is available and is what you later use to start cobrowsing. When it is false, initialization failed and `error` describes the failure.